Adding someone to an RBAC Group with the Claude API means saying which group and which User, and the two values travel in different parts of the request. The group's ID goes in the URL, as in `/v1/organizations/rbac_groups/{rbac_group_id}/members`, while the User's ID goes in the JSON body:

```json
{
  "user_id": "user_01WxYzAbCdEfGhJkMnPqRsTu"
}
```

These are the string parameters `rbac_group_id` (path) and `user_id` (body) of the Add RBAC Group Member endpoint. Only Claude Enterprise organizations have the endpoint, and it cannot change `"scim"` groups provisioned by an identity provider.